**I updated Claude Code and `/autocompact` shows a slider. How do I control it, and can I use the mouse?**

The slider arrived in Claude Code 2.1.326, for both `/autocompact` and `/scroll-speed`. It shows every value, and it takes the Home and End keys. Mouse clicks are supported with one condition: the slider takes clicks in fullscreen mode. Outside fullscreen, use the keyboard.

It was also made to fit narrow terminals. Separately, version 2.1.326 improved alignment and spacing in `/scroll-speed`, along with `/btw`, `/help`, the settings error dialog and dialogs that suggest a plugin or setting.